**Extra prerequisites for the EKS projected-token path**

The EKS projected-token path for Claude API Workload Identity Federation, in which the Anthropic SDK reads a Kubernetes service-account token from a file in the pod, has two requirements beyond the general AWS federation prerequisites. The EKS cluster must have an IAM OIDC provider enabled, and the person doing the setup needs `kubectl` access to the cluster.